On Claude Platform, a user profile marks the Claude API requests that your organization makes for one end customer. With user profiles in place, Anthropic can distinguish that customer's traffic from your own usage and from the traffic of every other end customer you serve. If Anthropic takes a safety enforcement action, such as a restriction or a ban, the action can land on that single user profile instead of your entire organization. Neither creating nor using a user profile requires you to give Anthropic identifying information about the end customer.